# Patent claim chart or civil element chart: a comparison

Anthropic's claude-for-legal repository includes a litigation-legal skill, `/claim-chart`, that builds two kinds of chart. Claude is told to ask which kind the user wants before anything else.

| | Patent claim chart | Civil element chart |
|---|---|---|
| What is mapped | Claim limitations, element by element | Elements of a cause of action or affirmative defense, against the evidence |
| Uses | Patent contentions, IPR (inter partes review) petitions or responses, FTO (freedom-to-operate) charts | Complaint plausibility checks, discovery planning, MSJ (motion for summary judgment) prep, order-of-proof outlines |
| Core documents | The patent, asserted claims, specification, prosecution history if available | Complaint or counterclaim for the counts actually pleaded; any answer for the affirmative defenses actually pleaded |
| Governing material | Any Markman order (the claim construction order) or stipulated constructions | Pattern jury instruction source; governing statute if the claim is statutory |
| Mapped against | Accused-product material or a prior art reference | Deposition transcripts, declarations, produced documents, expert reports |
| Effect of side | Flips the infringement/invalidity framing | Flips the burden |

Both modes rest on the same two files. The practice profile, `~/.claude/plugins/config/claude-for-legal/litigation-legal/CLAUDE.md`, gives Claude the role, work-product header, decision posture, document storage and case-theory scaffolding. The active matter's `matter.md` gives claims, defenses, side, jurisdiction, phase and theory.

The two modes also share four intake items: side (asserting or defending), jurisdiction or forum, phase, and any existing chart to load when `--review` is used. Phase may be pre-filing, pleadings, discovery, MSJ, trial prep or post-trial. According to the skill, phase leaves the chart the same and alters only how the output is framed.